**Comparison: Zoom's two OAuth token requests**

The authentication reference in the partner-built Zoom plugin for Claude (`partner-built/zoom-plugin` in Anthropic's knowledge-work-plugins repository) shows two ways to obtain a Zoom access token. OAuth 2.0 serves apps acting for a user, and Server-to-Server OAuth serves automation that runs without one.

| | OAuth 2.0 | Server-to-Server OAuth |
|---|---|---|
| Request | POST to `https://zoom.us/oauth/token` | POST to `https://zoom.us/oauth/token` |
| Header | `Authorization: Basic {base64(clientId:clientSecret)}` | `Authorization: Basic {base64(clientId:clientSecret)}` |
| `grant_type` | `authorization_code` | `account_credentials` |
| Other parameters | `code`, `redirect_uri` | `account_id` |
| Parameter location | Request body | URL query string |

The endpoint and the header match, so the differences lie in the grant type, the parameters and where those parameters go. The OAuth 2.0 body reads `grant_type=authorization_code&code={authCode}&redirect_uri={redirectUri}`. The Server-to-Server URL reads `https://zoom.us/oauth/token?grant_type=account_credentials&account_id={accountId}`.

What happens before the request also differs. An OAuth 2.0 app needs an auth code to trade, and it gets one after sending the user to this authorization URL:

```
https://zoom.us/oauth/authorize?response_type=code&client_id={clientId}&redirect_uri={redirectUri}
```

The Server-to-Server request contains no code, and the reference shows no authorization URL for it.

For the Server-to-Server request, the reference gives an example JSON response with three fields: the token itself in `access_token`, a `token_type` of `bearer`, and an `expires_in` of 3600.

```json
{
  "access_token": "eyJ...",
  "token_type": "bearer",
  "expires_in": 3600
}
```